**We're retiring the spend default on our design group in Claude Enterprise and raising the org-wide one. I have the group row's ID and a key with write scope. Which API calls do it?**

Neither change can be made through the Spend Limits API, even with `write:spend_limits`. Defaults at the seat-tier, group and organization levels are configured in claude.ai settings, so make both edits there.

The write endpoints handle individual members only. `POST /v1/organizations/spend_limits` accepts just `scope.type: "user"`, which rules out setting a new organization default. `DELETE /v1/organizations/spend_limits/{spend_limit_id}` removes per-user overrides and cannot delete a seat-tier, group or organization row, even when you have its ID. After editing the settings, check `GET /v1/organizations/spend_limits/effective` to see each member's resulting limit and its `source`.